**Where's the error code when a storage request is refused in Rust?**

*In my Python script I could read the code straight from the error text. After porting to Rust, the text doesn't show it.*

Rust differs from the other Anthropic SDKs here. When the Admin API refuses a customer-owned storage request (part of Enterprise Frontier Safeguards, in beta), SDKs such as Python, Go, Java, PHP and Ruby fail with an error whose text contains the entire response body. You find the code in that body at `error.details.error_code`. The Rust SDK's error text doesn't include the body, so searching it won't work. Call `error_code()` on the API error to get the code.